**Which JWKS mode fits an AWS STS issuer?**

*Registering AWS STS as a federation issuer for the Claude API. What goes in the `jwks` field?*

Choose discovery mode. In Workload Identity Federation (WIF), the federation issuer registers your AWS account's STS issuer URL with Anthropic. That URL exposes a public JWKS (JSON Web Key Set) endpoint, which is the reason discovery is the right setting. Replace the placeholder URL below with your account's own value, shown under **Get Token Issuer URL** on the AWS **IAM > Account settings** page once outbound federation is enabled. These values apply both in the Claude Console wizard and through the Admin API:

```json
{
  "name": "aws-sts",
  "issuer_url": "https://<uuid>.tokens.sts.global.api.aws",
  "jwks": { "type": "discovery" }
}
```